**Verification URL for a Helm-deployed MCP tunnel**

The URL `https://<route>.<your-tunnel-domain>/<path>` is the address used to test an MCP tunnel end to end after installing Anthropic's Helm chart on Kubernetes. MCP tunnels on Claude Platform are in research preview. The `<route>` segment is one of the keys under `gateway.config.routes` in `values.yaml`, and `<path>` is whatever path the upstream MCP server serves at. Put the URL in a Managed Agent session or a Messages API request so that the check runs from Anthropic's side. For the sample MCP server, whose route is `echo: http://hello-mcp:9000`, the address is:

```
https://echo.<your-tunnel-domain>/mcp
```